# How to list plugins across linked Claude Enterprise organizations

A company with several Claude organizations under one parent organization can read all of their plugin inventories through the Plugins API with a single key.

**Step 1: use a key that spans organizations.** Keys with `read:plugins` or `write:plugins` are confined to the organization where they were created. Use a `read:org_audit` or `read:compliance_org_data` key created for all linked organizations. It can read each linked organization that has access to the Plugins API. The second scope works only while the Compliance API is on.

**Step 2: collect the IDs.** Each organization's UUID appears in claude.ai's settings. The `org_`-prefixed form of the ID works as well.

**Step 3: send one listing per organization.** Add the ID as the `organization_id` query parameter, which every `GET` endpoint accepts. Without the SDK or the `ant` CLI, include both headers:

```http
GET /v1/organizations/plugins?organization_id=<organization UUID>
x-api-key: <key>
anthropic-version: 2026-10-21
```

Omitting the parameter reads the key's own organization. If the key has no organization of its own, the parameter is mandatory on each request.

**Step 4: read the response.** Plugins arrive in the `data` array, next to a `next_page` cursor of the form `page_...`. Every object carries `type` (`"plugin"`), `id` (`plugin_...`), `name`, `display_name`, `description`, `owner`, `marketplace_id`, `created_by`, `created_at` and `updated_at`. Version state is in `served_version_id`, `served_version_pinned`, `latest_version_id` and `manifest_version`. The remaining fields are `organization_installation_preference`, `organization_installation_preference_inherited`, `content_scan`, `components` and `reach`.

This approach is limited to reading. Plugins API writes take no `organization_id`, so changing a plugin requires a `write:plugins` key created in the organization concerned.